Route names listed in `relay authenticated` lines, with `at capacity` absent, is the log output you want from a Claude Enterprise MCP tunnel client. On Docker Compose those two signs come from filtering `docker compose logs tunnel-client` in the deployment directory. Helm adds a third, `2/2` under `READY` for every gateway pod. Together they make a passing connection check, which still leaves a current connection, the domain and the certificate unproven. For research preview tunnels it applies from release 3.0.0.

```bash
kubectl -n mcp-tunnel get pods -l app.kubernetes.io/component=gateway
kubectl -n mcp-tunnel logs -l app.kubernetes.io/component=gateway -c tunnel-client --prefix --tail=-1 |
  grep -E "relay authenticated|at capacity"
```